**Q: I cached a huge system prompt with prompt caching on the Claude API. Since it's cached, it shouldn't eat into my context window anymore, right?**

It still does. Prompt caching affects the price of the tokens in a cached prefix, and it has no effect on whether they count toward the context window. A 50k-token cached prefix on a model with a 200k-token window leaves 150k tokens for the rest of the conversation and the output, the same as without caching.

To deal with a shortage of room, use a context management feature. Server-side compaction (beta, on Claude 4.6 and later models and Claude Mythos Preview) summarizes earlier conversation, and context editing can clear old tool results or manage earlier thinking blocks.